**Code review: a Claude Code status line script**

The submitted Bash script reads the session JSON that Claude Code sends on stdin:

```bash
input=$(cat)
pct=$(echo "$input" | jq -r '.context_window.used_percentage')
hit=$(echo "$input" | jq -r '.prompt_cache.hit_ratio')
state=$(echo "$input" | jq -r '.pr.review_state')
echo "ctx ${pct}% cache ${hit} PR ${state}"
```

**Context percentage.** Early in a session, `used_percentage` and `remaining_percentage` may be `null`, so add a default. The same object offers `total_input_tokens`, `total_output_tokens`, `context_window_size` and `current_usage` (`input_tokens`, `output_tokens`, `cache_creation_input_tokens`, `cache_read_input_tokens`). If you read `current_usage` later, note that it can be `null` as well.

**Cache ratio.** The `prompt_cache` object, which holds prompt cache statistics and requires Claude Code v2.1.251 or later, doesn't exist before the main conversation's first API response. Its other keys are `warm`, `caching_observed`, `ttl` (such as `"1h"`), `expires_at`, `requests`, `misses`, `expected_rebuilds`, `cache_write_tokens`, `miss_recache_tokens`, `last_miss_at`, `last_miss_cause`, `miss_causes` and `recache_tokens_if_cold`.

**Review state.** The `pr` object lasts only while the current branch has an open pull request or GitLab merge request (merge requests need v2.1.234 or later), and it disappears on merge or close. Within it, `review_state` and `kind` can each be absent.

For absent fields, use jq's `// empty` fallback, as in `jq -r '.rate_limits.five_hour.used_percentage // empty'`. Suggested revision:

```bash
input=$(cat)
pct=$(echo "$input" | jq -r '.context_window.used_percentage // 0')
hit=$(echo "$input" | jq -r '.prompt_cache.hit_ratio // empty')
state=$(echo "$input" | jq -r '.pr.review_state // empty')
echo "ctx ${pct}%${hit:+ cache $hit}${state:+ PR $state}"
```